A newly hired reporter remembers hearing that someone in the newsroom once discussed a contact at the city water board. She doesn't know which colleague it was, where in Slack the talk took place, or what words were used. She asks what kinds of lookup Claude could run for her.

The Slack connector for Claude, listed in the Claude marketplace, has four search tools:

```
slack_search_public
slack_search_public_and_private
slack_search_users
slack_search_channels
```

Two of them are named for their scope: `slack_search_public` on one side and `slack_search_public_and_private` on the other. The remaining two are named for what they look for, with `slack_search_users` aimed at people and `slack_search_channels` aimed at channels. For the reporter, that means the colleague, the channel and the conversation each have a matching search among the four tools of the Slack connector.